**Filtering advisor consultations out of a subagent activity log**

An event handler for a Claude Managed Agents (beta) session with an advisor can't separate consultations by event type, because they use the ordinary thread events that every session thread sends. The name field is what distinguishes them. Check `agent_name` on thread lifecycle events, and check `from_agent_name` on the delivery of advice. In both fields, an advisor consultation carries the reserved value `anthropic.advisor`.